`endChat()` and `endVideo()` are the engagement control methods of the Zoom Contact Center Android SDK, and `releaseZoomCCService(key)` is its release method, according to the Android Reference Map. The map belongs to the Zoom plugin, a partner-built Claude plugin in the GitHub repository anthropics/knowledge-work-plugins. It shows both engagement control methods with empty parentheses and the release method with a single argument named `key`.